**Claude Code usage analytics: plan availability**

Claude Code usage analytics let an organization monitor how it uses Claude Code, tracking productivity metrics and adoption patterns across teams. The feature is not available to individual Pro, Max or Ultra plans at this time. It is available to Owners and Primary Owners on Team plans; to Owners, Primary Owners and Admins on Enterprise plans, which requires a Chat + Claude Code seat for usage-based plans or a Premium seat for seat-based plans; and to the Admin, Billing and Developer roles in the API Console.